**Abandoning a tool loop and ending its span**

Sometimes an application halts a Claude tool loop partway and has no plan to continue it. The loop, created in the Claude Python SDK with `runner = client.beta.messages.tool_runner(...)`, is represented in OpenTelemetry traces by a span named `anthropic.messages.tool_runner`, part of the SDK's beta tracing. One method call handles the abandoned runner and finishes that span as well. Use it whenever the runner is stopped and will not be resumed:

```python
runner.close()
```